**After `Sessions.Create` returns, how can I print something clickable to inspect the run?** A console app in C#, using the Claude Managed Agents beta. Our API key belongs to a workspace called Staging, if that matters.

Build the trace link from the session's ID. For a key in the Default workspace, the line is:

```csharp
Console.WriteLine($"Trace: https://platform.claude.com/workspaces/default/agents/sessions/{session.ID}");
```

Your workspace does matter. The `default` segment is right only when the API key is in the Default workspace, so a key outside it needs its workspace ID in that position. With that ID held in your own variable `workspaceId`:

```csharp
Console.WriteLine($"Trace: https://platform.claude.com/workspaces/{workspaceId}/agents/sessions/{session.ID}");
```

Here `session` is the object returned by `client.Beta.Sessions.Create`.